A second attempt at installing a Claude Platform MCP tunnel (research preview) with Helm needs two cleanup commands if the setup component failed the first time. Begin with `helm uninstall mcp-tunnel -n mcp-tunnel`. Uninstalling alone isn't sufficient, since the setup component ran as a pre-install hook Job and hook resources lie outside Helm's management. Finish with `kubectl -n mcp-tunnel delete job mcp-tunnel-setup`, which clears the leftover `mcp-tunnel-setup` Job, and then retry the install.